**Asking for a two-day pause on a mailing-list cleanup**

A charity's fundraising agent sends its donor mailing list to an address-cleaning vendor that can be very slow. Giorgos wants Claude to be able to hold for 48 hours at a stretch.

The Claude API's wait tool, part of async tools on models that support them, lets Claude wait for a result. Its `type` is always `wait_20261101` and its `name` is always `wait`. The optional `max_wait_seconds` field gives the longest that one wait can last, as an integer from `1` to `86400`. Two days is 172,800 seconds, which is outside that range, so the most he can declare in `tools` is:

```json
{ "type": "wait_20261101", "name": "wait", "max_wait_seconds": 86400 }
```

`cache_control` is also optional, as on any tool. The API tells Claude the `max_wait_seconds` value without enforcing it, so his application applies the limit.